After a successful (200) call to `POST /v1/organizations/federation_rules/{federation_rule_id}/workspaces` in the Claude API, the response body describes the enablement. It identifies the rule in `federation_rule_id` and the workspace in `workspace_id` and `workspace_name`, holds a timestamp in `created_at` and an actor ID in `created_by_actor_id`, and has a `type` of `"federation_rule_workspace"`. This return value of the beta Add Federation Rule Workspace endpoint is a `BetaFederationRuleWorkspace` object.